When user-facing replies from Claude Opus 5 come back longer than you want, state in the prompt that answers should be concise. Reducing effort may look like the obvious lever, but on this model a lower effort setting cannot be counted on to trim response length. Long default output is a Claude Opus 5 tendency, and direct prompting for brevity is the way to address it.